An IT helpdesk technician is used to Claude chiming in unprompted in the team's Slack channel. After a stretch in which Claude posted nothing there, new questions get no response, although Claude still answers in an older thread it had joined.

This is expected behavior in Claude Tag, Claude working inside Slack. If Claude hasn't posted in a channel for a while, it may stop reading new messages there, except in threads it's already part of. Mentioning it gets its attention again:

```
@Claude can you look at the printer question above?
```

The behavior applies only to channels set to **Respond automatically** that aren't attached to on-call. A channel attached to on-call is not subject to it.